**Missing Windows message loop: symptoms in the Zoom Meeting SDK**

A missing Windows message loop (the code that retrieves and dispatches queued Windows messages) produces three symptoms in a Zoom Meeting SDK for Windows application, as listed by the partner-built Zoom plugin's Windows Meeting SDK skill. Authentication times out even when the JWT is valid, joining a meeting times out, and no callback events fire. The skill warns that the failure resembles a network or auth issue while its real cause is the absent loop. Adding the message loop is the fix.